**Recipe: print a Claude reply live in Java, then act on how it ended**

*Goal.* Send a prompt to `claude-opus-5-6` with the Anthropic Java SDK, show the text as it arrives and finish with a complete `Message` that later code can examine.

*Step 1: describe the request.* The streaming method of the Messages API client takes a `MessageCreateParams`. This one names the model, allows up to 64000 tokens and holds one user message.

```java
MessageCreateParams params = MessageCreateParams.builder()
    .model("claude-opus-5-6")
    .maxTokens(64000L)
    .addUserMessage("Write a haiku")
    .build();
```

*Step 2: stream, accumulate and print.* A `MessageAccumulator` collects the events while the text deltas go to standard output.

```java
MessageAccumulator accumulator = MessageAccumulator.create();
try (StreamResponse<RawMessageStreamEvent> streamResponse = client.messages().createStreaming(params)) {
    streamResponse.stream()
        .peek(accumulator::accumulate)
        .flatMap(event -> event.contentBlockDelta().stream())
        .flatMap(deltaEvent -> deltaEvent.delta().text().stream())
        .forEach(textDelta -> System.out.print(textDelta.text()));
}
Message message = accumulator.message();
```

The closing call throws unless the stream was read to its end.

*Step 3: use the message.* The printed text is for the reader. For the program, `message` is where the content, tool calls, stop reason and usage are found, so there is no reason to stitch deltas together in a buffer.

*Variation: the request later gains tools that this code runs itself.* A streamed tool call can carry `{}` as its input even though the tool needs arguments. The SDK returns that empty object when the input was cut off and also when it was not valid JSON. Before running the tool, check `stopReason()` and confirm that the input holds what the tool requires.